A beekeeping dashboard has Claude summarize hive-sensor files from the command line. When the shell dies mid-command, the developer's code has no output to return and sends back an empty string.

The Claude API's bash tool (`bash_20250124`) runs nothing on Claude's side, and output reaches Claude only when the application returns a `tool_result` block. Failures use the same channel. Whether a single command failed or the entire bash session broke, the application should tell Claude what occurred with a `tool_result` carrying three things:

- `tool_use_id`: the `id` of the `tool_use` block that requested the command.
- `content`: a message describing what went wrong.
- `"is_error": true`: the flag that marks the call as failed.

For the dashboard, that means replacing the empty string with a sentence saying the session broke, setting the flag, and sending the block in the next `user` message.